"Make it as cheap to run as you can," says the founder of a houseplant subscription shop, whose agent writes a care calendar for each new order. The developer trims the prompt and assumes that anything she didn't configure costs nothing.

The agent is a Claude Managed Agents (beta) agent of the `multiagent_20261001` type, and on that type dynamic workflows default to on. They let the agent start workflow runs, and each agent in a run spends tokens. When the person paying has asked to keep cost down, or has said not to use workflows, the setting to send is:

```json
"workflows": {"type": "disabled"}
```

Leaving the field out at creation does not disable anything, so this has to be explicit. Once it is set, later updates that omit `workflows` keep it off, while an update sending `workflows: null` turns it back on.